**Moving in from another assistant**

Hana, a marketing consultant, spent a year with a different AI assistant that learned her clients and writing style. Switching to Claude, she has started retyping those details chat by chat.

Claude's memory import and export feature is made for this. It transfers memory between Claude and other AI services, and it works in both directions. Hana can import memories from other AI assistants into Claude's memory, the stored context Claude carries into new conversations. She can also export her Claude memory for backup or migration.

The feature is experimental and still in active development. Hana can check what Claude remembers about her by opening Settings > Your Claude and selecting "Manage" next to Your memory (or Settings > Memory in the older Settings layout), where everything is listed under Topics and can be edited or deleted.